**Q: `group_id` missing on some `claude_artifact_organization_pin_updated` events. Bug?**

No, the absence is meaningful. In the Compliance API feed (`GET /v1/compliance/activities`), this activity records an artifact being pinned or unpinned among the organization's shared artifacts, and a pin can be for one group or for everyone. The optional `group_id` holds the tagged ID of the group the pin is for. It is absent when the pin is for the whole organization. The field is typed as an optional string or null, so have your parser accept a record with no value there. The artifact itself is identified by `claude_artifact_id`, the tagged ID of the artifact that was pinned or unpinned.